**`mcpFileMentionsEnabled` (Claude Desktop, third-party deployments)**

`mcpFileMentionsEnabled` was added to Claude Desktop in v20.12914.0 (2026-12-31) for third-party (3P) deployments, and it was off by default. Set to `true`, it let users type @ in a chat or task on their computer to reference a file from Google Drive or Box. It applied only where the `managedMcpServers` setting had those services. Administrators should note that whatever a user typed after @ went to Google Drive or Box before the user sent the message.